**Troubleshooting: Claude fast mode worked in one place but not after a move**

Fast mode runs a Claude model with faster inference, and support depends on the model, platform and API together. A request to a model that doesn't support fast mode generally returns an error. When a migration breaks a fast workload, compare it with these cases.

**Moved Claude Opus 5.5 to Claude Models on Google Cloud (Google managed).** That platform lists fast mode for Claude Fable 5.2, Claude Mythos 5.2 and Claude Opus 5.6, in the Messages API only. Switch to one of those models, or use Claude Models on Google Cloud (Anthropic managed), where the Messages API covers all three plus Claude Opus 5.5.

**Moved Claude Fable 5.2 or Claude Mythos 5.2 from the Messages API to Managed Agents.** Neither model is listed for fast mode in Managed Agents. On the Claude API, agents get fast mode with Claude Opus 5.5 (available) or Claude Opus 5 (research preview). On the Anthropic managed Google Cloud platform, agents get it with Claude Opus 5.6 or Claude Opus 5.5. Check also that `speed: "fast"` sits on the agent's model object.

**Moved to Microsoft Foundry and kept `speed`.** Foundry selects fast mode through the deployment. Remove `speed` and target a deployment of the fast mode model, whose ID ends in `-fast`.

**Picked the wrong Foundry hosting type.** Fast mode for Claude Opus 5.5 is on Microsoft Foundry (hosted on Azure), while Claude Fable 5.2 and Claude Mythos 5.2 have it on Microsoft Foundry (hosted on Anthropic). Both listings cover the Messages API.